**If Claude's count endpoint refuses requests with code execution or MCP servers, where do I get token numbers for them at all?**

From the Messages API response. When you create a message that uses server tools or MCP servers, the response includes a `usage` object reporting the tokens used.

This is the route to take because the token counting endpoint, `messages/count_tokens`, returns an `invalid_request_error` for the MCP connector and for server tools such as code execution, web search, web fetch and tool search. The advisor tool is the one server tool it does accept. For the rejected cases, the figure arrives with the response to the real request rather than ahead of it.